Files API requests sent with another organization's key from a `limited` cloud sandbox in Claude Managed Agents (beta) fail with one of two status codes. File upload and download requests return 404. Other Files API requests return 403. Here "another organization" means one other than the session's organization, and both errors reach sandboxes in stages from December 14, 2026.